Unfinished work returned early in Claude Code is a symptom worth reading. It usually means extra steps: finding the point where the model quit, then sending another prompt so that it continues. Those steps can make the task more expensive than getting the setting right at the start. The likely cause is an effort level, the control for how hard the model works, that was set below what the task's complexity called for.